Reels, images, carousels and stories are the Instagram post types that a Claude user can publish through Windsor.ai, going by the Claude marketplace entry for the plugin that does it. That plugin is called Windsor.ai for Social Media, and Instagram is one of several networks where it handles organic posting from Claude.